**Handling encrypted thinking data from Claude**

A response from the Claude Messages API may contain a block whose payload is an opaque, encrypted string rather than readable thinking text. When you carry that block into a follow-up request, copy the string unchanged, exactly as you received it. The payload is the `data` field, and the block is a redacted thinking block, identified by `type: "redacted_thinking"`.

```json
{"type": "redacted_thinking", "data": "<unchanged encrypted string>"}
```